**Valid JSON arrived while the build was still going**

A well-formed JSON reply doesn't prove that the task is over. With async tools on the Claude Messages API, ending a turn during a running call is normal, and the API doesn't report which calls are running. A pipeline that stores the first parsed response as its result can save an interim one. Before treating the reply as final, check the calls you are still tracking, or read a completion field that you designed into the schema. This caution applies whenever structured outputs are combined with async tools, a supported pairing.